**Where a RAG pipeline keeps its embeddings**

An application that retrieves document text for Claude ends up with an embedding, a long list of numbers, for every chunk of its document. It needs a place that can hold those lists, compare them and search through them. A specialized kind of database is optimized for these three jobs, and a retrieval-augmented generation (RAG) pipeline saves its chunk embeddings there after normalizing them to a magnitude of 1.0. That kind of store is called a vector database.